**Q: My MCP server needs to call a third-party API for the user. Why not forward the token the MCP client already sends, or have the client fetch an extra token and hand it over?**

Both ideas are forms of token passthrough, and the Model Context Protocol proposal SEP-1036 (URL Mode Elicitation, created 2025-07-22, status Final) rejected both. Sending the MCP client's token on to external services was turned down because of the security concerns in MCP's Security Best Practices, which explicitly forbid token passthrough. Letting the client obtain additional tokens and pass them to the MCP server was rejected for the same reason. The accepted design is URL mode elicitation, in which the server sends the user to a URL in the browser so that the interaction bypasses the MCP client. SEP-1036 is a historical record, so check the current MCP specification for authoritative requirements.